**I'm new to the MCP community and was thinking of joining a Working Group mainly to chat about ideas. Is that what they do?**

Working Groups exist to build things. According to SEP-2149, the Model Context Protocol's group governance proposal (created 2025-01-15, status Final), a Working Group (WG) produces concrete deliverables: SEPs (Specification Enhancement Proposals), reference implementations and code. Active contribution is expected from the people who take part. If discussion and knowledge-sharing around a topic are what you're after, that describes MCP's other group type, the Interest Group, which also expects active contribution. SEP-2149 is kept as a historical record of the accepted design and doesn't reflect later changes.